`is_error: true` marks the tool result that the Claude SDK tool runner (beta) produces when a tool throws an exception. By default, the runner catches the exception and returns the error to Claude, which can then respond appropriately. The result contains the exception's message. In Python it contains the exception's type as well. The full stack trace is not part of it.